In `/claude-api latency-optimize`, which reduces waiting time in Claude API applications, an open decision is normally handled by stating a default and starting. Reading code, fetching pages and profiling where the time goes all proceed without waiting for the developer's answer. Spending is the single exception. Its default is always "nothing billed", so timing runs that cost API money do not start until the developer has said yes or has named a budget that covers them.